Someone following Anthropic's suggested sequence for the five courses in the anthropics/courses repository on GitHub starts with Anthropic API fundamentals, moves to the Prompt engineering interactive tutorial, and takes Real world prompting third. The sequence ends with Tool use in fifth place. Between Real world prompting and Tool use, in fourth place, is the course on measuring prompt quality, named Prompt evaluations.